A quality manager thinks the green line on the floor map is too lenient and asks, during the morning report, for it to be raised. The legend currently says: "Colours use default thresholds (75% / 60%), not confirmed for this plant."

The report run cannot make that change. In Claude for Manufacturing, the `daily-production-report` skill reads its colour cutoffs from the plant profile's `OEE thresholds` line, written as "good at or above X%, poor below Y%". When that line is missing or holds a placeholder, the skill uses the defaults and prints the note above once in the legend. The note disappears only when the plant has confirmed values.

A run cannot edit the profile, so she must go through the `onboarding` skill and the profile's two-turn approval. Whichever source the cutoffs come from, the legend always prints the active ones.